**Removing a resource from a session is a DELETE call. On Claude Models on Google Cloud (Anthropic managed), does it need the session delete permission?**

No, Google Cloud IAM checks `sessions.update` for it. The `sessions.delete` permission covers only `DELETE /v1/sessions/{session_id}`, which deletes the session itself. These are the routes that `sessions.update` authorizes:

```
POST   /v1/sessions/{session_id}
POST   /v1/sessions/{session_id}/events
POST   /v1/sessions/{session_id}/resources
POST   /v1/sessions/{session_id}/resources/{resource_id}
DELETE /v1/sessions/{session_id}/resources/{resource_id}
```

In order, they update the session, send events to it, and add, change or remove one of its resources. The predefined roles `roles/claude.user` and `roles/claude.admin` include `sessions.update`. `roles/claude.viewer` doesn't, so a Viewer can read a session's events and resources but gets an HTTP 403 error when sending an event or changing a resource.